Tired of complaints that Claude can't verify guests in a channel spanning several Slack workspaces, an organization Owner named Tomás plans to loosen the rule and expects the channel to work like any other.

In Claude Tag, setting **How should Claude work in channels with guests** to **Full access** for the scope, a value only an organization Owner can choose, does remove the guest check. A channel shared across an Enterprise Grid still differs from a single-workspace channel. If its workspaces connect to different Claude organizations, Claude refuses with "This channel is shared among several Claude workspaces, so Claude cannot respond here." If they all share Tomás's one Claude organization and **Respond in all channels** is on, Claude replies using only the organization's default access and settings.

The value also applies to every guest channel the scope covers.